`research-agent` is the tag given to the Docker image of the Claude Agent SDK research agent in Anthropic's claude-cookbooks repository. The image is built from the `claude_agent_sdk/` directory, with `hosting/Dockerfile` supplied as the Dockerfile and the current directory, written as a dot, as the build context:

```bash
cd claude_agent_sdk/
docker build -f hosting/Dockerfile -t research-agent .
```

The ephemeral mode of Tier 1, Local Docker, runs this image by that tag.